**Q: I've done security reviews for years and want Claude to do a first pass on some code. What does Anthropic's sample prompt for that include?**

The example in Anthropic's "Skills explained" guide (March 5, 2026) asks for a comprehensive security review in four parts. It lists vulnerability types to check, including injection flaws, authentication and authorization issues, broken access control and cryptographic failures. For each issue it requests a severity level (Critical/High/Medium/Low), the location in the code, an explanation of the risk and how it could be exploited, a specific fix, and best practice guidance. A placeholder asks the user to describe the code's purpose, language or framework, and environment. It then asks about OWASP Top 10 vulnerabilities and dependencies with known vulnerabilities. The prompt ends: "Please prioritize findings by severity and potential impact."